**Q: Someone on my team keeps saying "signature" and "summary" when we discuss Claude's thinking output. Is that our internal slang, or are those real platform concepts?**

They are real. Summaries and signatures are both documented parts of how thinking blocks and redacted thinking blocks work in a Claude API response. Those two block kinds are what a response can contain when thinking is used.

In practice, a thinking-related block shouldn't be modeled as a bare piece of text with nothing else to know about it. When you design storage or display code for these blocks, read what Anthropic's thinking blocks reference specifies for summaries and for signatures. The same reference explains how the blocks stream and how they go back to the API, so the topics can be reviewed together.